In the same week, a brand lawyer at a consumer goods company gets two requests. Marketing wants an early read on a proposed product name, and sales has spotted a competitor using something close to the company's logo and wants a letter telling it to stop.

Both requests map to agents in the `ip-legal` plugin of Anthropic's Claude for Legal repository. The Trademark Clearance Screener does first-pass clearance with a knockout check and confusion heuristics. The Cease & Desist Drafter drafts a C&D (cease-and-desist letter) or triages one, calibrated to the user's enforcement posture.

```
/ip-legal:clearance
/ip-legal:cease-desist
```

The screener's clearance is only a first pass. The letter is a draft as well: Claude for Legal plugins have explicit gates before anything is sent, and a lawyer reviews and verifies it first.